**Glossary of document terms for Claude API citations**

Citations let Claude attach the supporting passage, and its position, to the claims it makes about a supplied document. The feature is stable, and all active Claude models support it.

**Document type.** The category of material inside a `document` block. Citations work with exactly three: plain text, PDF and custom content. The choice determines what material fits best, how it is divided, and what kind of position a citation reports.

**Chunk.** A piece of a document that serves as the unit of citation. The API cuts plain text and PDF text into sentences, and it leaves custom content divided the way the developer sent it.

**Plain text document.** The type for simple text and ordinary prose, such as an essay or a policy memo. Sentence splitting happens automatically, and a citation marks its passage with character indices counted from 0.

**PDF document.** The type for PDF files that contain text. Its citations name pages, counted from 1.

**Custom content document.** The type for lists, transcripts, specially formatted material, and any case that needs more granular citations. No additional chunking is applied, and citations refer to block indices counted from 0.

**Inline delivery.** Placing the document in the message itself, as base64 data, as text, or as a URL. Plain text travels inline as text, and a PDF travels as base64 or as a URL.

**`file_id`.** A reference to a file uploaded earlier through the Files API. Plain text documents and PDFs can both be supplied by `file_id` instead of being placed in the message.